**Unrecognized model IDs still count toward spend caps**

A request through a Claude apps gateway is never metered as free just because its model ID is unrecognized. With no matching `pricing.overrides` row and no list price found for the upstream ID or a mapped `models[].id`, the cost is computed at $5/$25 per million input/output tokens. Warnings from the gateway, one kind at boot and one per ID at runtime, signal that this has happened. The fallback rate is called the unknown-model tier.